Priya maintains a handful of custom shortcuts that her team types into Claude Code, and every few weeks someone messages her to ask what one of them does. She wonders where the explanations should live so the questions stop landing on her.

The plugin-dev plugin in Anthropic's GitHub repository anthropics/claude-plugins-official covers this in its command-development skill. A reference file there, `documentation-patterns.md`, collects strategies for creating self-documenting, maintainable slash commands, which are Markdown files invoked as `/command-name`. Its position is that well-documented commands are easier to use, maintain and distribute, and that "Documentation should be embedded in the command itself, making it immediately accessible to users and maintainers."

For Priya, that means writing the purpose, usage and examples into each command's own file, where both a teammate using the command and a future maintainer will find them.